The WorkOS connector gives Claude a way to discover what it can do in a user's WorkOS workspace. Claude can list the supported WorkOS operations together with the inputs each one takes, and then pick the right operation for the user's request. The connector's Claude marketplace listing presents this ability under the heading "Discover what's available."